Anthropic's Python SDK gives Python applications a client for the Claude API. It covers three styles of use: synchronous operations, asynchronous operations and streaming. It also integrates with five cloud platforms, namely Amazon Bedrock, Claude Platform on AWS, Claude Models on Google Cloud (Anthropic managed), Claude Models on Google Cloud (Google managed) and Microsoft Foundry. The two Google Cloud entries are distinct integrations, and so are the two on the Amazon side.